**Turning a repeated explanation into instructions**

The second time a teammate has to explain something is the moment to write it down for the team's AI agent. Capturing the explanation as written instructions is how the agent learns the way that particular team operates, according to Claude Academy's course "Building effective human-agent teams." The feature suited to this is Agent Skills, since a written skill lets the agent reuse those working methods later.